The `/skills` command in Claude Code, which shows a listing of skills, received two changes in version 2.1.86 (March 27, 2026). Skill descriptions in the listing were capped at 250 characters, with the aim of reducing context usage. The `/skills` menu was also switched to alphabetical order so that it would be easier to scan.